**Fresh install of self-hosted Claude Managed Agents. What order do I do things in to hook an agent up to an MCP server?**

Allow the host first and save the agent last. A self-hosted Claude Managed Agents server connects only to Model Context Protocol (MCP) hosts on its allowlist, and a new install has nothing on that list.

1. Add the MCP server's exact hostname to `mcp.allowed_hostnames` in the settings file.
2. Apply the change.
3. Add the MCP server's URL to the agent with the MCP connector, and save the agent.

Reversing the order fails, because saving an agent that names a host missing from the allowlist returns a `400` error.